**How cma-dispatcher is allowed to observe sandbox pods**

Following the state of a session's sandbox pod, including the moment its worker exits, takes read access to pod objects in the namespace. For Anthropic's `cma-dispatcher` on the claim path (`-claim-mode sandbox_claim`, where it creates a SandboxClaim for each CMA session), three verbs in the namespaced Role supply that access: get, list and watch. They are granted on the resource `pods`, whose API group is the core group, the empty string `""`.